**Detecting claim anomalies with no model calls**

Producing a ranked `referrals.json` from a claims database takes no model at all in the detection stage. Detector modules named `scripts/dNN-*.js`, one per detector and each using a common Finding shape, are run, and `scripts/pipeline.js` follows the order run → gate → roll up → rank → `referrals.json`. The command that runs every detector is the sweep of the fraud-detection skill in Anthropic's anthropics/healthcare GitHub repository, where `<lob>` is the line of business:

```
scripts/screen.js <corpus.duckdb> <quarter> <lob>
```